To check which clusters carry which surface markers, the totalVI reference in the scvi-tools skill of Anthropic's Bio-Research plugin averages protein expression over the cells of each Leiden cluster. Proteins are chosen by substring, so any name containing CD3, CD4, CD8, CD19 or CD14 is included. This is the protein side of CITE-seq cell type annotation, used together with RNA markers. The averages for protein column `i` come from the denoised matrix `adata.obsm["protein_denoised"]`:

```python
mask = adata.obs['leiden'] == cluster
mean_expr = adata.obsm["protein_denoised"][mask, i].mean()
print(f"  Cluster {cluster}: {mean_expr:.2f}")
```